Subagent flows need an extra check before an eval hill-climb, the loop that changes a Claude-powered app and re-runs a fixed eval. Confirm that the parameters under iteration (model, effort and prompt) really arrive at every subagent that the flow spawns. Confirm as well that traces record the subagents' turns. A knob that silently fails to propagate turns each round spent on it into a no-op.